**Will this `ant` command reach Amazon Bedrock?**

Naming a Bedrock region doesn't guarantee where a Claude request from the `ant` CLI goes, since `ANTHROPIC_AUTH_TOKEN`, Workload Identity Federation variables and other cloud platforms' settings can send it elsewhere. You can find out before sending a message. Keep the region setting identical to the one planned for the request, and look for `(active)` on the row labeled `Bedrock` in the output of `ant auth status`.

```bash
ANTHROPIC_BEDROCK_REGION=us-east-1 ant auth status
```